If a claude.ai project that used to have one ID now appears as an archived classic project plus a second project with a different ID, an upgrade is the likely explanation. Upgrading archives the original and creates its counterpart in the new projects experience, called the upgraded project. An integration built on the project tag endpoints (beta) shouldn't expect any field to say which new ID goes with which old one, because nothing of that kind exists.